One year separates the two lifecycle dates of a legacy Opus model on Claude Platform: a release on April 16, 2026, and a commitment that retirement will not happen before April 16, 2027. A developer who schedules a migration can treat the later date as a lower bound, because retirement may fall on or after it but not earlier. These dates belong to Claude Opus 4.7, whose status is listed as "Active (legacy)".